**I figured `checkout` and `present_products` in commerce-agents run on my storefront MCP server like the cart tools do. Is that how it works on Managed Agents?**

They run somewhere else. In Anthropic's commerce-agents shopping agent on Managed Agents (beta), both are presentation tools, which are custom tools that your host app executes. There are 7 of them: `present_products`, `present_comparison`, `present_plan`, `present_guide`, `present_order_status`, `checkout` and `present_suggestions`. A call to any of them reaches your app as an `agent.custom_tool_use` event, and your app answers with a `user.custom_tool_result`. The `checkout` tool does not place an order or charge a card; it renders the cart for the host to complete. Cart tools such as `add_to_cart` do come from the `storefront` MCP server.